After pasting an enormous log file into Claude Code and getting `Prompt is too long`, a site reliability engineer named Owen types "try again". He expects the session to shrink itself and carry on, but it stays stuck.

Claude Code has a last-resort form of automatic compaction for cases where it can't summarize a whole exchange: it keeps the newest prompt word for word and summarizes everything before it. It skips this recovery when the content it would carry forward holds no model reply and less than about 1,000 tokens of your own text. A short retry sent after an oversized paste, like Owen's two words, is such a case.

His way out is to start fresh:

```text
/clear
```

He can then resend the question with less of the log pasted in.